A developer of a game-localization pipeline started a translation run without any spending limit. An hour in, she sees costs climbing and tries to attach a limit to the run in progress. The API answers with a 400.

Claude Managed Agents session budgets are create-only. A budget, the hard spend cap on one session, has to be supplied in the call that creates the session, and adding one to a session created without it returns a 400. For a session that already has a budget, updates accept exactly two changes: changing the cap, or removing the budget.

If she might ever want a ceiling, she should set one at creation and adjust it later. In Python:

```python
session = client.beta.sessions.create(
    agent=AGENT_ID,
    environment_id=ENVIRONMENT_ID,
    budget={
        "type": "limit",
        "max_list_cost": {"amount": "5000", "currency": "USD"},
    },
)
```

The amount is in cents, so this caps the session at $50.00.